**`ant apply` and the Sentry MCP tool check**

`ant apply` is the `ant` CLI command that publishes a new version of the agent in the Sentry autofix quickstart for Claude Managed Agents:

```bash
ant apply
```

The quickstart's README says to follow each newly published agent version with a check in the Managed Agents Console. The five Sentry MCP tools (tools reached through Sentry's MCP server) should still be enabled with **always allow**, and the rest of Sentry's tools should remain disabled. A permission that has slipped to `always_ask` would park an unattended session, so no pull request would open.